`sessions.create`, called as `client.beta.sessions.create(...)` in Python, can open a session for a multiagent agent in Claude Managed Agents (beta). The call below passes the coordinator's ID as `agent`, an environment ID as `environment_id`, `async_tools` set to enabled, and a `budget` limit. The budget amount is in cents, so `"2500"` caps the session at $25.00, workflow runs included. Here `agent` and `env` are an agent and an environment created earlier.

```python
session = client.beta.sessions.create(
    agent=agent.id, environment_id=env.id, async_tools={"type": "enabled"},
    budget={"type": "limit", "max_list_cost": {"amount": "2500", "currency": "USD"}},
)
```